"Make it faster", in those words or any equivalent, tells `/claude-api latency-optimize` to act. The subcommand still reads the Claude API calling code and timing logs first, but it then writes the changes into the working tree, uncommitted and individually revertible, without asking whether it should. Paid changes are the exception. One that raises cost is proposed with its price and stays out of the code until the developer picks a cost limit covering it. Billed timing runs and commits also each need their own yes.